**Our Claude Code plugin marketplace lives on disk under `/opt`. Should I allowlist it as `file` or `directory`? They look the same to me.**

Both types in the managed-only `strictKnownMarketplaces` allowlist require a `path` field holding an absolute path, but they point at different things. A `file` entry's `path` is the absolute path to a `marketplace.json` file. A `directory` entry's `path` is the absolute path to a directory that contains `.claude-plugin/marketplace.json`.

```json
{
  "strictKnownMarketplaces": [
    { "source": "file", "path": "/opt/acme-corp/plugins/marketplace.json" },
    { "source": "directory", "path": "/opt/acme-corp/approved-marketplaces" }
  ]
}
```

These two types match exactly, so write the entry to mirror how the marketplace gets added.